A service that calls several Claude models, say Claude Haiku 5.5 for routing and Claude Opus 5.6 for other steps, needs to know where each model stands in its lifecycle and what Anthropic has committed to regarding its retirement. One reference answers this for all of them. Status and retirement commitments for every Claude model are given in Anthropic's model deprecations documentation.